An afternoon has gone into polishing instructions that tell a lead agent when to hand work to its helpers. The developer, who builds a furniture-assembly AR app, wonders whether that text matters much.

Anthropic tested this on Claude Managed Agents multiagent orchestration, October 21 to 23, 2026, across 134 repository coding tasks. Claude Opus 5.5 at `medium` effort orchestrated Claude Haiku 5.5 subagents at `medium`, once with a 113-word delegation prompt as the orchestrator's system prompt and once with no added prompt.

With the prompt, 67.9% of attempts passed at $3.27 USD each, or $4.81 USD per passed attempt. Without it, 68.8% passed at $3.35 USD each, or $4.86 USD per passed attempt. The results were similar, and a configuration with a longer prompt was not reported. The developer can begin with no delegation prompt and keep one only if the app's own tasks improve.